**Where do I put my `requirements.txt` so the Claude API's code execution tool installs my dependencies first?**

Uploading one won't install anything. The container behind the code execution tool has no internet access, and for that reason no packages can be installed at runtime. The code Claude runs there is limited to the Python libraries that come pre-installed.

Compare your dependency list with what ships in the container. It includes pandas, numpy, scipy, scikit-learn and statsmodels for data science, matplotlib and seaborn for charts, sympy and mpmath for math, and file libraries such as openpyxl, pypdf and python-docx. If a package you need is not among the pre-installed ones, the task has to be written without it.